**I've always forced a tool call to get predictable arguments back. Since Claude Fable 5.2 rejects forced tool choice, what's the replacement?**

That depends on why you forced it. If you want the tool actually called, leave `tool_choice` at `auto`, name the tool in your instruction, and set `strict: true` on the tool. That flag is strict tool use, which makes the call match your schema. If the tool was only a trick for getting schema-valid JSON out of the model, drop it and use JSON outputs instead.

Both features belong to structured outputs, which Claude Fable 5.2 doesn't offer in organizations with customer-managed encryption keys. There, omit `strict` and validate in your code.